Some people want to set the direction of a search without doing the searching themselves. They would like to say in general terms what Claude should look for, then leave the actual queries and the analysis of what comes back to Claude. Among Claude's capabilities of web search, extended thinking, and research, the one that helps with this extra steering is web search.